**Does the Deploy on AWS plugin for Claude do architecture diagrams? I heard it outputs something draw.io can use.**

You heard correctly. Deploy on AWS, a plugin in the Claude plugin marketplace, can generate AWS architecture diagrams, and its output format is draw.io XML, the format used by the draw.io diagramming tool. The plugin's listing describes these diagrams as validated. Diagram generation is listed alongside the plugin's main job, which is deploying applications to AWS with architecture recommendations, cost estimates and Infrastructure as Code deployment.